**Option 3: Collect Results from Futures**

Option 3 is the fix that Claude Sonnet 4.6 (`claude-sonnet-4-6`) recommends for the Python web scraper in the Claude Cookbook memory tool tutorial (May 22, 2025). It avoids shared state. A future is the handle that `executor.submit()` returns for work running in a thread; only the main thread reads these and appends to local lists. The instance attributes are assigned once, after all threads complete.

```python
results = []
failed_urls = []

with ThreadPoolExecutor(max_workers=self.max_workers) as executor:
    futures = [executor.submit(self.fetch_url, url) for url in urls]

    for future in as_completed(futures):
        result = future.result()
        if "error" in result:
            failed_urls.append(result["url"])
        else:
            results.append(result)

self.results = results
self.failed_urls = failed_urls
return self.results
```